**Decision guide: does the Cursor webinar on Claude Opus 4 match what you want to learn?**

The resources section of claude.com hosts an on-demand webinar called "How Cursor is pioneering new coding frontiers with Claude Opus 4". Anthropic bills the session as a technical deep dive, and its speakers come from both Anthropic and Cursor. The cases below match common goals to what the webinar is described as covering.

**You want to see the model at work.** The webinar includes live demonstrations of advanced planning and coding, carried out in Cursor with Claude Opus 4.

**You are building an AI agent.** Best practices for building AI agents are one of the stated subjects.

**You write prompts for programming tasks.** Prompt engineering means shaping the instructions that a model receives. The session covers best practices on prompt engineering for coding.

**You care about performance.** The description says that the webinar covers how Cursor optimizes Claude's performance, and technical strategies for optimizing performance appear among the things viewers will learn.

**You use Claude Opus 4 and want more from it.** How to get the most from Claude Opus 4 is the first item on the webinar's list of learning goals.

**You work with a different Claude model.** Claude Opus 4 is the only model version named in the webinar's title and description, and it is the model used in the demonstrations.